The fallback credit beta asks two things of a developer who writes their own retry after a Claude refusal: send the `fallback-credit-2026-07-01` beta header on both the first request and the retry, and place the refusal's `fallback_credit_token` on the retry. In the Python SDK, the retry looks like this, where `response` is the refused response and `messages` is the original conversation:

```python
retry = client.beta.messages.create(
    model="claude-opus-4-8",
    max_tokens=1024,
    cache_control={"type": "ephemeral"},
    messages=messages,
    fallback_credit_token=response.stop_details.fallback_credit_token,
    betas=["fallback-credit-2026-07-01"],
)
```

These steps are needed only for hand-written retries on the Messages API. Some refusals carry no token.